**Is there a way to get financial data on public companies inside Claude without copying numbers in by hand?**

One option is Fiscal.ai, a connector listed on the Claude marketplace. A connector links Claude to an outside service so that Claude can draw on that service's data during a conversation. Fiscal.ai appears under the tagline "Clean Public Equity Fundamental Data", which signals its focus: fundamental data on publicly traded equities. According to its listing, the connector gives access to institutional-grade financial data directly within Claude. The phrase "institutional-grade" is the listing's own description of the data. The marketplace page includes an "Add to Claude" link for connecting it.